`AgentDefinition` describes a subagent in the Python Claude Agent SDK. A subagent is a separate agent instance that the main agent can spawn for a focused subtask. `AgentDefinition` is imported from `claude_agent_sdk` together with `query` and `ClaudeAgentOptions`, and each definition becomes a value in the `agents` dict, whose keys are the subagent names.

```python
import asyncio
from claude_agent_sdk import query, ClaudeAgentOptions, AgentDefinition


async def main():
    async for message in query(
        prompt="Review the authentication module for security issues",
        options=ClaudeAgentOptions(
            agents={
                "code-reviewer": AgentDefinition(
                    description="Expert code review specialist.",
                    prompt="You are a code review specialist.",
                    tools=["Read", "Grep", "Glob"],
                    model="sonnet",
                ),
            },
        ),
    ):
        if hasattr(message, "result"):
            print(message.result)


asyncio.run(main())
```